**Q: I clicked Submit for review and a dialog popped up. Is my Linked billing app submitted now?**

Not yet. Publishing a Linked billing app in the Claude Platform OAuth beta takes two clicks on **Submit for review**. The first, on the app's page in the Claude Console, opens the dialog box, and it requires that unsaved changes on the app's tabs are saved beforehand. The second, at the end of the dialog box, submits the app. Between them, the dialog box may display **Prove your domain**, **Include your connectors**, and a checkbox for accepting the Linked Billing Beta Terms, which it labels the Linked Billing Terms. After the second click, the status reads **In review**, unless invoiced billing exempts your app from review.